**`listing.tools` in a Python pinning flow**

`listing.tools` holds the tools from an `mcp_tool_listing` block, which the MCP connector (beta) returns when the Messages API asks a Model Context Protocol server for its tools. In this Python SDK example, the first request is unpinned and the second pins the copy. The final `print` shows no `mcp_tool_listing` type.

```python
import anthropic

client = anthropic.Anthropic()
mcp_servers = [{
    "type": "url",
    "url": "https://example-server.modelcontextprotocol.io/sse",
    "name": "example-mcp",
    "authorization_token": "YOUR_TOKEN",
}]
messages = [{"role": "user", "content": "What tools do you have available?"}]

first = client.beta.messages.create(
    model="claude-opus-5-6",
    max_tokens=1024,
    betas=["mcp-client-2026-09-15"],
    mcp_servers=mcp_servers,
    tools=[{"type": "mcp_toolset", "mcp_server_name": "example-mcp"}],
    messages=messages,
)

listing = next(block for block in first.content if block.type == "mcp_tool_listing")

second = client.beta.messages.create(
    model="claude-opus-5-6",
    max_tokens=1024,
    betas=["mcp-client-2026-09-15"],
    mcp_servers=mcp_servers,
    tools=[{
        "type": "mcp_toolset",
        "mcp_server_name": "example-mcp",
        "tools": [
            {
                "name": tool.name,
                "description": tool.description,
                "input_schema": tool.input_schema,
            }
            for tool in listing.tools
        ],
    }],
    messages=messages,
)

print([block.type for block in second.content])
```